# Why a skill's folder and its identifier must agree

In the Agent Skills format, the directory containing `SKILL.md` and the identifier declared inside that file have to be the same string. A skill stored in a folder called `code-review` therefore declares `code-review` in its frontmatter. The identifier is also restricted in form: at least 1 and at most 64 characters, drawn from lowercase letters `a-z`, digits `0-9` and hyphens. A hyphen cannot be the first or last character, and two hyphens cannot appear in a row. All of these rules apply to the required frontmatter field `name`.